**Catching gaps and overlaps before a multi-team build**

Gaps and overlaps between teams should be looked for ahead of the build when a single change reaches across several services and teams. The check is done by comparing sub-specs, which every team writes to state what it is responsible for and links back to the main spec. That main spec has one owner. Anthropic recommends this arrangement in its December 2026 article on the software development lifecycle, "The path to an AI-native SDLC."